The Meeting SDK iOS 5-Minute Preflight Runbook is a checklist in the partner-built Zoom plugin for Claude. It lives at `partner-built/zoom-plugin/skills/meeting-sdk/ios/RUNBOOK.md` in the GitHub repository anthropics/knowledge-work-plugins, and it is meant to be used before deep debugging of a Zoom Meeting SDK integration on iOS. The runbook describes itself as an operational convention that is recommended, not a required skill file. The entrypoint of the skill is `SKILL.md`.